`build-mcp-server`, the entry skill of Anthropic's mcp-server-dev plugin, points to two routes for deploying a remote Model Context Protocol (MCP) server. It names Cloudflare Workers as the fastest deploy, described as zero to a live URL in two commands and documented in `references/deploy-cloudflare-workers.md`. The other route is a portable Node/Python scaffold, built on Express or FastMCP, which runs on any host and is documented in `references/remote-http-scaffold.md`.